**Q: I always figured SDK retries were free insurance, so I never touched the client config. Could they be behind our slowest Claude API tasks?**

They could. Retries take time, and when requests are rejected with 429 rate-limit errors, the retries can become your latency tail, meaning the slowest tasks (p99).

Two checks apply. First, compare the SDK client's timeout and retry settings with your latency target instead of assuming that the current values fit it; the errors documentation says what is retried. Second, keep rate-limit headroom, so that traffic stays far enough below your limits that 429 retries don't set the tail.

Find out why the slow tasks are slow before changing anything, since the right lever depends on the cause.